# Self-test: schema compilation errors in Claude structured outputs

The Claude API compiles the JSON schemas used by structured outputs, meaning JSON outputs and strict tool use (`strict: true`). Some rules and limits differ on Claude 5.5 and earlier models.

**1. A JSON output request on the Claude API fails with a 429 `rate_limit_error` and code `schema_compilation_rate_limit_exceeded`. Did Claude run?**
No. The error comes first, and it means the organization has used up its share of compile time.

**2. How does the same situation look on Amazon Bedrock?**
It returns a 529 error. Claude Models on Google Cloud (Google managed) does likewise.

**3. What else produces a 529 before Claude runs?**
An `overloaded_error`, returned while the API is busy compiling schemas.

**4. An app sends a single schema. Which requests are still more prone to these errors?**
Those on Amazon Bedrock or Claude Models on Google Cloud (Google managed), those from an organization with HIPAA readiness enabled, and those in a workspace with a customer-managed encryption key. Send all three kinds more slowly.

**5. A request with 30 strict tools, far below the explicit cap of 256, gets a 400 reading `Schema is too complex for compilation.` How is that possible?**
Internal limits also govern compiled schema size. The combined complexity of the request's schemas exceeded what can be compiled efficiently.

**6. Which features inflate the compiled result?**
Nested objects, union types, optional parameters and tool count are examples. They interact, so the result can grow out of proportion.

**7. A schema passes the explicit check but reaches the 180-second compilation timeout. What is the fix?**
Reduce the schema's complexity, the same remedy as for the 400 in question 5. Very large compiled results are what might reach the timeout.